**The `members` path of a Zoom Phone call queue**

`/phone/call_queues/{callQueueId}/members` is where the Zoom Phone API manages the members of a call queue. GET lists them, POST adds members, and DELETE on this path unassigns all members. Unassigning a single member needs the longer path ending in `memberId`. The four operations appear in the Phone reference of the partner-built Zoom plugin in Anthropic's knowledge-work-plugins repository.

```
GET    /phone/call_queues/{callQueueId}/members              listCallQueueMembers
POST   /phone/call_queues/{callQueueId}/members              addMembersToCallQueue
DELETE /phone/call_queues/{callQueueId}/members              unassignAllMembers
DELETE /phone/call_queues/{callQueueId}/members/{memberId}   unassignMemberFromCallQueue
```